When a restaurant's kitchen closes for the night, its ordering bot on Claude Fable 5 should stop taking orders and start offering reservations. So far the developer has pasted "ordering is now disabled" into a user message, which leaves the ordering tool in place.

Mid-conversation tool changes (beta header `inline-tools-2026-09-15` or `mid-conversation-tool-changes-2026-07-01`) express the switch explicitly. Both operations are content blocks, `tool_removal` and `tool_addition`, on a `{"role": "system", ...}` message appended to `messages[]`. In Python:

```python
{"role": "system", "content": [
    {"type": "tool_removal", "tool": {"type": "tool_reference", "name": "place_order"}},
]}

{"role": "system", "content": [
    {"type": "tool_addition", "tool": {"type": "tool_reference", "name": "book_table"}},
]}
```

A removal message must sit immediately before an assistant message or be last in `messages`. A tool added by reference must already be declared in `tools[]`. The `tools` array itself is not edited, so the cached prefix survives.